**Thinking blocks are turning up in the middle of my tool loop on Claude Sonnet 5.6. Bug? And will it hit my bill?**

It is expected behavior. Reasoning that appears partway through a loop of tool calls is interleaved thinking, part of adaptive thinking and on by default in the Messages API.

Account for it in two places when a task makes many tool calls. For cost estimates, each round of thinking is billed as output and then as input for the rest of the turn. For output limits, `max_tokens` applies to each request separately, so it doesn't bound the loop as a whole. A task budget is the way to give Claude a target for the turn.